**Q: What should come back from my token endpoint after a grant passes? Could one broad token cover all our MCP servers? The caller is a self-hosted Claude Managed Agents deployment.**

Return a short-lived bearer token, and don't return a refresh token. One broad token won't do: each token issued in exchange for a workload authorization grant needs an audience that only one MCP server accepts, namely the server named in the request's `resource` parameter. If you run a search MCP server and a ticketing MCP server, a token requested for search must carry an audience that ticketing rejects. The MCP server enforces its half by checking the audience, along with issuer, expiry, and scope, before it acts.